# Worked Example: Reading an AWS Key Config with curl on the Claude API

An engineer has the ID of a CMEK (customer-managed encryption key) external key config and wants to see which AWS key it points to. The Claude API's Get External Key endpoint, `GET /v1/organizations/external_keys/{external_key_id}`, suits the job because it fetches one config in the caller's organization by ID.

**The request.** With the ID in `EXTERNAL_KEY_ID` and the API key in `ANTHROPIC_API_KEY`, the engineer runs:

```bash
curl https://api.anthropic.com/v1/organizations/external_keys/$EXTERNAL_KEY_ID \
    -H 'anthropic-version: 2026-10-21' \
    -H "Authorization: Bearer $ANTHROPIC_API_KEY"
```

**The response.** An example 200 response looks like this:

```json
{
  "id": "ekey_01SDCCSbTxrXDpWc1phhtcfK",
  "attachment": {
    "type": "attached"
  },
  "created_at": "2024-10-30T23:58:27.427722Z",
  "display_name": "prod-us-key",
  "geo": "us",
  "provider_config": {
    "kms_arn": "arn:aws:kms:us-east-1:111122223333:key/abcd1234-5678-90ab-cdef-000011112222",
    "type": "aws",
    "region": "us-east-1",
    "role_arn": "arn:aws:iam::111122223333:role/anthropic-cmek"
  },
  "type": "external_key",
  "updated_at": "2024-10-30T23:58:27.427722Z",
  "user_profile_id": "uprof_01SDCCSbTxrXDpWc1phhtcfK"
}
```

**Reading it.** Nine fields appear at the top level: `id`, `attachment`, `created_at`, `display_name`, `geo`, `provider_config`, `type`, `updated_at` and `user_profile_id`. The object's own `type` is `"external_key"`, its `display_name` is `"prod-us-key"`, and its `geo` is `"us"`.

The engineer's answer is nested in `provider_config`. There `"type": "aws"` marks an AWS key, `kms_arn` holds the key's ARN, `region` is `us-east-1`, and `role_arn` is `arn:aws:iam::111122223333:role/anthropic-cmek`. The name `type` occurs three times in this response with different values: `"external_key"` at the top level, `"attached"` inside `attachment`, and `"aws"` inside `provider_config`.